Staffing questions get their own place in the strategic briefs of Anthropic's claude-cookbooks chief of staff agent, which is built with the Claude Agent SDK. Four topics are requested: "Team capabilities required", "Hiring implications", "Retention considerations" and "Competitive talent landscape". Claude obtains them through the subagent named `recruiter`, and they appear under the Talent Perspective heading that the `strategic-brief` slash command prescribes.